The Level 2 Weekly Protocol in the Decision Tree Navigation skill of Anthropic's bio-research plugin structures the weekly session of strategic evaluation, which the skill calls Level 2. It has six steps:

1. Clear your head (walk, coffee, change of scene).
2. Review what happened this week.
3. Ask: What did we learn?
4. Ask: What should happen next?
5. Update the decision tree.
6. Plan next week's Level 1 work, meaning the hands-on execution.